Every cookie on a small budgeting website is set to `SameSite=Strict`, and the lead developer would like the main session cookie to remain that way. A colleague adding Claude account login says the setting has to be loosened for the return trip.

Both can get what they want. In Sign in with Claude, a beta feature of Claude Platform, the back end creates `state`, `nonce`, and a PKCE code verifier for each sign-in and stores them with the user's browser session. The cookie that ties those three values to the browser must arrive on the redirect from `auth.claude.com`, so that cookie needs `SameSite=Lax`.

It doesn't have to be the main session cookie. The site can add a cookie of its own for the sign-in, set to `SameSite=Lax`, and read the stored values through it at the callback. The main session cookie stays `Strict`.